Marek has just updated his HTTP MCP server for the 2026-07-28 version of the protocol. He connects with the MCP Inspector, and none of the new behavior is being exercised, so he starts to suspect his own build.

The cause is a setting called the protocol era, which has to be decided for an HTTP server. The Inspector's default era is `legacy`. To exercise the 2026-07-28 behavior, Marek sets the era to `modern` or `auto`. For a saved server he does this in Server Settings, or as `protocolEra` in the catalog file (the catalog is the Inspector's writable server list).

For an ad-hoc target, the era is passed at launch with `--protocol-era`, which takes `legacy`, `auto` or `modern`:

```bash
mcp-inspector --server-url https://api.example.com/mcp --transport http \
  --protocol-era modern
```